**Questions and answers on Anthropic's "The founder's playbook: Building an AI-native startup"**

*How is the playbook structured?*
It follows four core stages of the startup lifecycle, named Idea, MVP (minimum viable product), Launch, and Scale. Anthropic remapped these stages for what is possible in 2026.

*What does it provide for each stage?*
Four things accompany every stage: goals, exit criteria, common failure modes, and AI-powered exercises that work at that stage.

*Does it cover research on problems, competitors, and customers?*
Yes. It shows how AI can be used to run customer discovery, to map a competitive landscape, and to validate a problem hypothesis.

*What does it say about code that AI writes?*
Its concern is technical debt in AI-generated MVP codebases. It shares architecture, scope, and security practices intended to keep that debt from accruing.

*How does it treat product-market fit?*
It supplies a measurement framework whose job is to separate genuine product-market fit from early hype.

*Which companies appear in it?*
Founder stories come from Vulcan Technologies, HumanLayer, Carta Healthcare, Anything, and Ambral. Anthropic's list of featured companies ended with "and more," so these five are not the complete set.